Placing Claude Opus 5.5 as orchestrator over Claude Sonnet 5.5 subagents scored mean F1 0.831 at $139 USD per run on Anthropic's internal defect-search benchmark on Claude Managed Agents. The orchestrator ran at `high` effort and called a subagent for each corpus part. Claude Sonnet 5.5 working alone scored 0.760 at $103 USD, which is 7.1 points lower. Compared with Claude Opus 5.5 alone at `medium`, the pairing was 0.4 points higher (95% interval 1.1 lower to 1.9 higher) and cost 31% less.